**Q: Does platform.claude.com have an llms.txt? Under `/docs` or somewhere else?**

It has one, and it sits at the root of the site, with no `/docs` segment in the path:

```
https://platform.claude.com/llms.txt
```

The file is an LLM-optimized documentation index for Claude Platform, that is, an index of the documentation prepared for large language models (LLMs) to read. Claude Platform lists it as one of two resources for AI ingestion. The other does live under `/docs`: the API primer for Claude ingestion, at https://platform.claude.com/docs/en/claude_api_primer, is a concise API guide meant for Claude. Fetch llms.txt when a model needs the index, and the primer when Claude needs the short API guide.